Missed Zoom webhook events leave an integration without updates it was supposed to receive. The remedy given by the Zoom plugin in anthropics/knowledge-work-plugins is to poll the Zoom REST API on a periodic basis and use the results to repair what was missed. Its guide for combining `zoom-rest-api` and `zoom-webhooks`, titled "Automatic Skill Chaining: REST API + Webhooks", calls this practice reconciliation and words it as "periodic REST poll to repair missed webhook events."